A team lead keeps shared scripts that name models with a `[1m]` ending. After updating Claude Code, he sees that some model names in the interface no longer show that ending or its label, and he worries his scripts will break.

They won't break on that account. Claude Code 2.1.311 changed model names and IDs to drop the `[1m]` suffix and its label on models where the suffix has no effect. The suffix is still accepted, so a script that includes `[1m]` continues to be accepted. The change applies only to models where the suffix makes no difference, so he can leave his scripts as they are or remove the suffix for those models.